Availability of Claude citations is decided by the API in use, not by the model. Citations are the references that tie a statement in Claude's response to the passage of a supplied document that supports it. In the Messages API, every model supports them, so the `model` value is never the obstacle. In Managed Agents the feature is not available, whichever Claude model is involved.